# Troubleshooting `configs` keys in `browser_toolset_20260801`

These checks apply to the browser toolset in the Claude API beta Messages endpoint (POST `/v1/messages`). The toolset is one `tools[]` entry that declares the browser tool family, and its optional `configs` object carries overrides for the family's individual members, keyed by member name.

**A member still uses its defaults.** Check whether its exact key is in `configs`. Overrides are per member, and defaults apply to any member whose key is absent. An entry for `left_click` says nothing about `double_click` or `triple_click`, which have keys of their own.

**A guessed mouse key does not match a member.** Compare it with the real names. Clicks are `left_click`, `right_click`, `middle_click`, `double_click` and `triple_click`. Dragging is `left_click_drag`. The press and release members are `left_mouse_down` and `left_mouse_up`, and pointer movement has `mouse_move` and `hover`.

**A tab override covers too little.** Tab handling is split across `new_tab`, `list_tabs`, `switch_tab` and `close_tab`, and `navigate` is a separate key. Changing all tab behavior means writing an entry for each of the four tab members.

**It is unclear whether every member must be listed.** None must be. Each key is optional and may be null. These three entries are equivalent:

```json
{"type": "browser_toolset_20260801"}
```

```json
{"type": "browser_toolset_20260801", "configs": null}
```

```json
{"type": "browser_toolset_20260801", "configs": {}}
```

**A member is missing from what the model is served.** Look for an override that disables it. Members disabled via `configs` are removed from the schema of the family's tool.

**The entry has a `name` field.** Remove it, since the toolset entry carries no `name`.